The Common Room prospect skill sets rules for how Claude presents query results. The order follows signal strength or fit score where available, and is not alphabetical. Only what the query returned is shown, with "—" standing in for a missing field. Claude is also told to flag any result whose data is thin or whose most recent signal is older than 90 days.